**Briefing for organization admins: the Claude Code 2.1.302 release**

Several items in the October 16, 2026 release (2.1.302) affect what admins see and what their members are told.

**Claude Tag admin settings.** Claude Tag, whose features include Claude in Slack, had its admin settings rearranged. Claude's access was organized into four tabs:

- Bundles
- Connectors
- Skills and plugins
- Channels

**The Roles page.** In organization settings, the roles created for Claude Tag channel managers were gathered into a collapsed section that sits below the organization's own roles. An admin who cannot see a channel manager role at first glance should expand that section.

**Repository search.** Searching for repositories in Claude Tag admin settings grew to cover as many as 100 connected GitHub accounts. It also became able to find private repositories beyond the first 5,000 of a GitHub App install.

**Routines in cloud sessions.** A routine's page gained a banner explaining why the last run did not start. One possible reason is that the organization hit its limit on concurrent cloud sessions, so a member who asks about a missed run can read the banner first.

**The `/feedback` command.** An organization's policy can turn `/feedback` off. The message that members see in that case used to direct them to an organization admin. After 2.1.302 it sends them to GitHub issues.